**Questions and Answers: Working with One Session Resource in the Claude API Beta**

*How many endpoints does the beta Sessions Resources API have?*

It has five. The Claude API beta places them under `/v1/sessions/{session_id}/resources`, with `{session_id}` identifying the session, and they cover adding, listing, getting, updating and deleting session resources.

*Which call fetches one particular resource?*

Get Session Resource does. It is a GET request to a path that ends with `{resource_id}`, the identifier of the resource:

```
GET /v1/sessions/{session_id}/resources/{resource_id}
```

*Which call removes a resource?*

Removal is handled by Delete Session Resource. The path is the one used for retrieval, and the method is DELETE:

```
DELETE /v1/sessions/{session_id}/resources/{resource_id}
```

*What type describes a retrieved resource?*

The type is `ResourceRetrieveResponse`, described as the requested session resource. Its value is one of three types: `BetaManagedAgentsGitHubRepositoryResource`, `BetaManagedAgentsFileResource` or `BetaManagedAgentsMemoryStoreResource`.

*Does an updated resource have a different set of possible types?*

No. `ResourceUpdateResponse`, described as the updated session resource, is also one of `BetaManagedAgentsGitHubRepositoryResource`, `BetaManagedAgentsFileResource` or `BetaManagedAgentsMemoryStoreResource`. The two response types have separate names but share these three alternatives.

*Which identifiers are needed to get or delete a resource?*

Both paths contain two placeholders. The session's identifier goes in `{session_id}`, and the resource's identifier goes in `{resource_id}`.